**The effort tradeoff in brief**

Effort, on the Claude Platform, touches two things a developer pays: latency, the wait for a response, and cost. The price of gains in either is intelligence. No model switch is involved, since the exchange takes place within a single model. A developer chooses the effort level for each request, and the feature is documented at platform.claude.com/docs/en/build-with-claude/effort.